**My round-trip test for Claude Managed Agents fails: I send `{"name": "grep", "enabled": false}` in the toolset's `configs` and get back an entry with an extra key. Why?**

The extra key is `type`, and your test should expect it. In a `configs` entry of `agent_toolset_20260401`, `name` identifies the built-in tool and `type` carries the same value. Requests may omit `type` because the server infers it, but responses always include it, so your entry returns with `"type": "grep"`. Sending `type` yourself with that value is also valid.

When writing the comparison, remember that entries don't all accept the same fields. Besides `enabled` and `permission_policy`, entries for `web_search` and `web_fetch` also accept web settings, such as `allowed_domains` and `blocked_domains`.